**Is api.github.com needed if git already goes through Anthropic?**

It can be. `--use-anthropic-git-proxy` routes a runner's `github.com` git traffic through `api.anthropic.com`, but the need for `api.github.com` doesn't depend on that flag. A Claude Code self-hosted environment, which runs cloud sessions on runners in your network and is in public beta on Team and Enterprise plans, needs egress to `api.github.com` on port 443 when two conditions hold together. The runner image includes the GitHub CLI, and you give sessions a github.com credential such as a `GH_TOKEN`.

Be careful with that credential: Claude can use any GitHub credential a session can read, with whatever access it grants, so keep broadly scoped ones away from sessions.